Faced with a large task whose steps can be foreseen, a developer using Claude can split it into pieces that are much smaller and more specific than the original. Dividing the work into such subtasks is the central insight behind the workflow pattern, the architecture in which an application makes a predefined series of calls to Claude.